# Triage by timing: when did the managed MCP server fail in Claude Desktop?

A help desk can narrow down a managed MCP server failure in Claude Desktop by asking how far the user got. Collect two things first: the message shown in the app and `main.log` from the logs directory on the device. For connection failures caused by the network, read the `[error]` line that has the server's name and the word `failed`.

**"No sign-in window ever opened."** Ask whether the app said "Connection to server failed. You can try again." or, on Claude Desktop 5.1231.0 or later, "Couldn't connect to {server}. Try again later. If it keeps failing, ask your IT admin whether a firewall or proxy is blocking MCP traffic." If the log also holds an HTML block page, a firewall or secure web gateway blocked the request. Forward the page to the network team so they can allow MCP traffic to the server's host, then have the user sign in again.

**"The log says `Unexpected content type: text/html`."** A web page with a success status arrived instead of the server's response, and the page itself wasn't logged. Rule out a wrong **URL** that points at a website before asking the network team about blocked MCP traffic.

**"The browser part worked, then it failed."** Look for a token endpoint error such as `client_secret is missing`. The entry has a **Client ID** but the identity provider wants the secret too, so add the secret and **Authorization server**.

**"It says connected, but tool calls fail."** Search for `mid-session refresh did not rotate` with an OAuth error code such as `invalid_request` as the `reason`. The provider refused a token refresh, and Claude Desktop, treating the error as temporary, retries without prompting for sign-in. Correct whatever the provider's sign-in log reports for that request.